**Intake form: questions for a team that wants its CLI available to the agent**

Fill this in before requesting an `environment_variable` vault credential in Claude Managed Agents (beta). With this credential type the sandbox holds only an opaque placeholder. The real secret replaces it at egress, the point where a request leaves the sandbox, and the agent never sees the value. The type is not yet supported with self-hosted sandboxes.

**1. Does the tool transmit the secret exactly as it read it?**
A yes is required. The value must go out verbatim, in a part of the request (header or body) that the credential's `injection_location` setting enables.

**2. Does it inspect the key's format on launch?**
Such a check runs inside the sandbox against the placeholder, and the tool might refuse to accept it.

**3. Does it sign requests with the secret?**
If so, this credential type will not work. A signing scheme such as AWS SigV4 derives the signature locally, so it is computed from the placeholder and comes out invalid.

**4. Does it trade the secret for a session token?**
An OAuth client-credentials grant is a typical case. Substitution works on outbound traffic only, which means the token in the reply lands in the sandbox with no redaction. Perform the exchange in your own code and put the resulting token in the vault instead.

**5. Which operations does the agent need, and which does the key permit?**
List both. Whatever the key permits is within the agent's reach, so any permission beyond the first list increases the potential damage if the agent acts unexpectedly. Request a key limited to the first list.